# Decision guide: which Claude Code setting fits your multi-agent need?

**"Nobody here should run background agents."** Use `disableAgentView`. A value of `true` shuts off `claude agents`, `--bg`, `/background`, and the on-demand supervisor. Every settings file accepts the key, but organization-wide enforcement comes from managed settings. Agent view is available when the key is unset or `false`.

```json
{
  "disableAgentView": true
}
```

**"I want to watch agent team teammates side by side."** Use `teammateMode`, and match the value to your terminal.

| Your situation | Value |
| :- | :- |
| One pane is enough | `"in-process"`, the default, which runs teammates in the main terminal pane |
| You move between terminals | `"auto"`: split panes inside tmux, or inside iTerm2 when `it2` is on your `PATH` or tmux is installed, and in-process otherwise |
| You want split panes on macOS, Linux, or WSL | `"tmux"`, which uses tmux or iTerm2 as detected from the terminal |
| You want iTerm2's native panes | `"iterm2"`, which works through the `it2` CLI |

**"This session should not act on messages from my other sessions."** Use `crossSessionInbound`. Pick `"hold"` for a notice with no delivery or `"refuse"` to discard the message. `"accept"` delivers it to Claude, and leaving the key unset lets Claude Code decide per message.

**"Ask me before Claude messages my session on another computer."** Use `isolatePeerMachines` with `true`, on Claude Code v2.1.224 or later. The approval for a cross-machine `SendMessage` appears even in `bypassPermissions` mode, and it is skipped by default.